**Trusted organizations for sandboxes** is a setting on the Security page of the Claude Console that lets another organization's credentials work in Claude Managed Agents (beta) sandboxes. A person with the admin role in the organization that runs the session enters the ID of the organization owning the credential, with room for up to 20. Nothing is required from the organization being added. Start a new session afterward, since sandboxes already running do not receive the change.